**Q: I assumed I need Verified status from Anthropic before users can sign in through my connector. And my colleague's server only serves public data, so does that one need a login at all?**

Neither Verified status nor any separate approval is needed for authentication to work with Claude's client, so there's nothing to wait for on that front.

What the Connectors Directory does require depends on what the tools touch. If your MCP server's tools act on a user's account, the connector must use OAuth 2.0. A server that only provides public data, like your colleague's, can use no authentication. Whichever case applies, confirm that authentication works for Claude's client before you open the developer portal at claude.ai/directory/manage to submit.